### Unknown messages inside a Safety Case

*Reviewing an EFS Safety Case tied to one customer's profile, I see messages that don't look like theirs. Bug? They've asked to see the case.*

That can happen. With Anthropic's Enterprise Frontier Safeguards (EFS), a Safety Case that names one customer's user profile may also list messages from other customers of your platform. Handing it over untouched could expose those messages.

Filter it first. Look up each message ID in your platform's log of message IDs to learn which customer it belongs to. Keep only the messages you sent with the requesting customer's user profile, drop the rest, and show them that reduced version.